**Fetching from sites that are already approved**

Gabriel, a graduate student, has Claude Code pull pages from the same two reference sites every day and wants fewer reviews of those lookups. He works in auto mode, where a classifier model normally checks a subagent's task before it starts, each action while it runs, and its final report.

He can add `WebFetch(domain:...)` allow rules for the two sites. For the `web-fetch` subagent, Claude Code can skip the first two checks when those rules or the preapproved domains cover every URL in its task.

The subagent then starts in `dontAsk` mode, which denies calls that would otherwise prompt. Any other fetch that needs approval, such as a link to a third site, is denied. The third check still runs, so the classifier reviews the subagent's work and report when it finishes.